Lin's data team keeps hitting failed package installs when Claude runs commands, and they also want Claude to read public tutorials. She has been collecting registry hostnames by hand.

In Claude Desktop on third-party (3P), version 20.3155.0 or later, two entries in the egress allowlist `allowedEgressHosts` cover both needs:

```json
[
  { "host": "*", "tools": ["WebFetch"] },
  { "host": "$packageManagers", "surfaces": ["claude", "code"] }
]
```

The first opens public web pages to Web Fetch, the built-in tool that retrieves a URL. The second opens GitHub and common package managers' sites, such as npm and PyPI, to shell commands and Web Fetch. Since `$packageManagers` includes `github.com`, a shell command can send data there with any account's credentials.

Because every entry is an object, this list doesn't limit the built-in browser. To keep it closed, Lin adds the entry `"none.invalid"`, which matches no website, and leaves `builtinBrowserAllowedDomains` empty.